A false tool result can cause a call to be allowed in Claude Managed Agents (beta) if your `user.message` made the call conditional and the result appears to show the condition was met. The server accepts such results as possible evidence without treating them as your intent, meaning your own requests. Fetched webpages, responses from MCP servers, and messages passed between session threads are likewise excluded from intent, yet remain readable and able to affect subsequent decisions. All of this applies to the `auto` permission policy, where the server evaluates each call.